A direct-only tool is one that Claude calls itself and that Claude's code in the code execution container cannot call. Making a tool direct-only is a workaround for the `Circular $ref detected` error, which the Claude API returns when a tool with a recursive `$ref` in its `input_schema` is enabled for programmatic tool calling (`code_execution_20260120` or later). Leave `allowed_callers` out of the definition, or set it as follows:

```json
{
  "allowed_callers": ["direct"]
}
```

Other tools in the same request can still be called programmatically.